A service account key whose linked account isn't an admin can't give anyone the admin role through the Admin API, and the same holds for a personal key. Making the account an admin satisfies only one of two conditions in a Claude Console organization. The other is a setting that an admin must turn on, accepting that a leaked key could then be used for sensitive actions such as changing who has access. It is the exception for API keys, named **Allow API keys to perform sensitive actions** on the Console's Security page.